A DevOps engineer at a media company uses Claude Platform on AWS. She has a colleague's command for adding a team area, but it targets `api.anthropic.com` with a bearer token, and she works with AWS credentials.

On Claude Platform on AWS, the beta Create Workspace endpoint has a regional host, and requests are signed with AWS SigV4:

```bash
curl https://aws-external-anthropic.$AWS_REGION.api.aws/v1/organizations/workspaces \
    -H 'Content-Type: application/json' \
    -H 'anthropic-version: 2026-10-21' \
    --aws-sigv4 "aws:amz:$AWS_REGION:aws-external-anthropic" \
    --user "$AWS_ACCESS_KEY_ID:$AWS_SECRET_ACCESS_KEY" \
    -H "x-amz-security-token: $AWS_SESSION_TOKEN" \
    -H "anthropic-workspace-id: $ANTHROPIC_AWS_WORKSPACE_ID" \
    -d '{"name": "Workspace Name"}'
```

Curl's `--aws-sigv4` option carries the Region and `aws-external-anthropic`, and `--user` supplies her access key ID and secret access key. The `x-amz-security-token` header holds the session token, while `anthropic-workspace-id` holds `$ANTHROPIC_AWS_WORKSPACE_ID`. The `Content-Type` and `anthropic-version: 2026-10-21` headers match those in the `api.anthropic.com` call.